Gareth finished connecting Claude to Okta for his advertising agency, and now the head of copywriting asks how her team actually gets in and when their access will exist. With Okta single sign-on (SSO) for Claude, access is granted in the Okta app's **Assignments** tab, where Gareth assigns either individual people or whole Okta groups. He assigns the copywriters' group.

Timing depends on the provisioning method. With SCIM enabled, which is available only on Enterprise plans and eligible Console organizations, Okta automatically provisions the assigned people. With JIT, people are provisioned on their first SSO login. The agency is on a Team plan and uses JIT, so each copywriter is provisioned the first time they sign in through Okta.